# Welcome letter to a new engineer on an agent team

Welcome aboard. Our product runs Claude as an autonomous agent, and three parts of the Claude Platform will fill your first week.

Start with Claude Managed Agents. Anthropic launched it in beta on April 8, 2026 as a fully managed agent harness, and it came with secure sandboxing, built-in tools and streaming through server-sent events. The workflow at launch ran through the API: developers created agents, configured containers and ran sessions there. One detail is easy to miss. Every endpoint required this beta header, so our client attaches it in a single shared place:

```
managed-agents-2026-04-01
```

Next, get comfortable with the `ant` CLI, which launched on the same date. It is a command-line client for the Claude API, and it arrived with three benefits: faster interaction with the API, native integration with Claude Code, and versioning of API resources in YAML files. The third is why you will find YAML files describing API resources in our repository, reviewed like any other code.

Finally, learn to ask the API about models instead of trusting memory. On March 18, 2026, the Models API gained capability fields. Listing models with `GET /v1/models`, or fetching one with `GET /v1/models/{model_id}`, returned `max_input_tokens`, `max_tokens` and a `capabilities` object. When someone proposes a different model for an agent, query those fields to discover what it supports and paste the result into the pull request.

Your first task is to read our YAML resource files and trace one session from creation to its streamed events.